"Did the plugin actually help, yes or no?" An engineering manager asks Diego this about the Claude Code plugin his team maintains, and she has no time to read individual test runs.

Diego can show her the top of `report.html`, the HTML report that `claude plugin eval` writes (Claude Code v2.1.269 or later). Its verdict line and tiles answer whether the plugin helped across the whole suite. A case is a prompt with pass/fail checks called graders, and the baseline is the same case run without the plugin.

- **Suite score** is the mean of the per-case with-plugin scores.
- **Ablation Δ** is how far the suite score sits above or below the baseline score.
- **Cases** counts how many cases met the threshold, which `--threshold` sets (default `1.0`).
- **Perfect runs** is the share of with-plugin runs in which every grader passed.

A verdict line reads like "Plugin effect: +33.3 pts vs baseline, improved 2, flat 1, regressed 0 of 3 cases".